**The same email address shows up three times for one date in my Claude Code Analytics API export. Should I dedupe?**

Don't drop them; sum them. A record in the Claude Code Analytics API covers one combination of dimension values, so an actor (a user or API key) gets a separate record for each mix of `terminal_type`, `customer_type`, `subscription_type` and `is_remote` that day. Someone who worked in both `vscode` and `tmux` appears at least twice, and keeping just one row would undercount them. This Python snippet totals sessions per actor, where `records` holds the `data` entries from all pages:

```python
from collections import Counter

sessions = Counter()
for r in records:
    actor = r["actor"]
    name = actor.get("email_address") or actor.get("api_key_name")
    sessions[name] += r["core_metrics"]["num_sessions"]
```